Coach Lindqvist has finished wording an end-of-season questionnaire for her swim team's families. She wants to make it live, send families the address, and shut it down once enough answers have arrived. Since she changed the wording with `edit-survey`, she assumes the same tool will publish it.

In Jotform's Survey Builder plugin for Claude, it does not work that way. `edit-survey` changes a survey's questions, order or design, and its description says: "Use share-survey for publishing or closing." The component she needs is `share-survey`, which shares the checked respondent link or manages survey collection, including publication. She uses `share-survey` to publish the questionnaire, to get the respondent link for families, and later to close collection.